**Why Claude needs custom tools to set a reminder**

Setting a reminder looks like a small job for Claude, but it runs into three limits. Claude might know today's date without knowing the exact time. It doesn't always add time correctly, particularly when the target lies many days ahead. It also has no built-in means of creating a reminder. The remedy is tool use: the developer writes custom tools, each handling one specific task.

A tool function is ordinary code that the developer writes. In the Claude with Amazon Bedrock course, these are plain Python functions. One gets executed when Claude decides that it needs more information to help the user, and Claude then takes the function's result into account when it formulates its reply.

A reminder system pairs each limit with a tool:

| Limit | Tool |
|---|---|
| The exact time may be unknown | Get the current date and time |
| Date arithmetic is imperfect | Add a duration to a date and time |
| No way to schedule anything | Set a reminder |

The first tool is the simplest and takes only a few lines of Python:

```python
from datetime import datetime, timedelta

def get_current_datetime(date_format="%Y-%m-%d %H:%M:%S"):
    return datetime.now().strftime(date_format)
```

Three qualities make this a good starting model for other tool functions. The name `get_current_datetime` says what the function does. Its one parameter, `date_format`, is clearly named and has a sensible default, `"%Y-%m-%d %H:%M:%S"`. The return value is the current timestamp, which is exactly what the name promises.